Browsing is the way to go when you don't know a Claude Code plugin's exact name. In a terminal session you can see the plugins your marketplaces offer, narrow them down by typing a search, and open any one's details with **Enter**. That list is the **Discover** tab, and it is where the panel opens when you enter `/plugin` by itself, without naming a plugin.